The `replayed` flag in hand-written message thread code (beta, Messages API) records whether the last reply came from a replay, meaning the whole conversation resent in a new create request. When the next continue request returns `thread_not_found` while the flag is set, the code stops threading that conversation.

```python
# after a successful create request
replayed = previous_id is not None
# after a successful continue request
replayed = False
# when a continue request fails
if code == "thread_unsupported_request" or (code == "thread_not_found" and replayed):
    threaded = False
```